**Q: All my test samples for the grader are a paragraph or two long. The Claude API app I'm evaluating sometimes writes several pages. Am I missing a check?**

Yes. The grader (the function that turns an output into a score, whether exact match, unit test, end-state check or LLM judge) has to cope with the longest output a model might plausibly produce, so test it on that. Build or find an output of that length and run it through. Watch for three things: the grader truncating the text before scoring, timing out, or crashing. Each of these is a defect in the grader. If it does crash during a run, record the case as `status: error` and do not score it as a model failure.